The Claude Code setting `permissions.blockReadsOutsideWorkingDirectories` affects more than shell commands in the Bash sandbox. With the key set to `true`, Claude's file tools, including Read and Grep, also refuse most reads outside your working directories. The block has exceptions: some files stay readable, and in some cases it skips sandboxed commands. The key goes in a settings file and needs Claude Code v2.1.257 or later.